**pagesjaunes in the Claude marketplace: an overview**

The Claude marketplace lists a plugin called pagesjaunes, and its purpose is to help a user find the right local professional in France. The listing carries an "Add to Claude" button, which is how a user adds the plugin.

The starting point is a description of a need. According to the plugin's marketplace listing, a user tells Claude what they are looking for and receives a selection of the most relevant French businesses. The listing names five kinds of business that can appear in that selection: tradespeople, restaurants, hotels, shops and services near the user.

A selection is followed by a closer look at each candidate. The listing says that users can check opening hours, reviews, photos, contact details and practical information, so that they can make the right choice quickly. It also describes the whole path as taking place inside the chat: "From search to getting in touch, everything happens naturally, without leaving the conversation."

Three tools come with the pagesjaunes plugin, each listed under its own identifier:

- `get_business_details_and_phone`
- `search_businesses`
- `search_businessesId_by_name`

Two of the identifiers begin with `search_` and one begins with `get_`. The third name in the list mixes styles, with a capital I in `businessesId` and underscores elsewhere.